Whether a member's one-to-one Slack direct messages with Claude Tag (Claude in Slack) show up in per-user cost depends on whether that member has connected a Claude account. If the account is connected, the legacy Claude Enterprise endpoint `GET /v1/organizations/analytics/user_cost_report` includes the cost of those messages; if it is not, the messages are absent from the report. Included direct-message cost is recorded under the product `claude-tag`.